Tomás is writing the form renderer for a Model Context Protocol (MCP) client in TypeScript. He needs a complete list of the pick-from-a-list fields that a server might send when it asks the user for input, a feature called elicitation.

SEP-1330, created 2025-08-11, gathers them in union types:

```typescript
export type MultiSelectEnumSchema =
  UntitledMultiSelectEnumSchema | TitledMultiSelectEnumSchema;

export type EnumSchema =
  SingleSelectEnumSchema | MultiSelectEnumSchema | LegacyEnumSchema;
```

`MultiSelectEnumSchema` covers multiple choice, with plain values or with display names. `EnumSchema` rolls up three families: single-select (itself untitled or titled), multi-select, and the legacy schema that uses the non-standard `enumNames` property. Tomás therefore has five concrete shapes to render. Changes made after SEP-1330 reached Final status do not appear in the proposal, so he confirms the list against the current MCP specification.